**Q: I read that server-side fallbacks don't exist on Google Cloud. Does that include the Anthropic managed offering? I'm on Claude Sonnet 5.5.**

That statement is about Vertex AI, Google's platform, where server-side `fallbacks` is unsupported. On Claude Models on Google Cloud (Anthropic managed), the `fallbacks` field is available in beta, and that includes the `"default"` form on Claude Sonnet 5.5. The `"default"` form goes with the beta `server-side-fallback-2026-07-01`, and the array form takes either that one or `server-side-fallback-2026-06-01`.

Have a backup ready. If the API rejects the `fallbacks` field, remove it from the request and use the SDK's `BetaRefusalFallbackMiddleware` in its place.